Before a Confidential Information Memorandum goes out to buyers, management should check it for factual accuracy, and legal should be involved in the confidentiality disclaimer and any regulatory disclosures. Within the document, sensitive customer data stays anonymized unless the seller gives approval, and a disclaimer page is included. These safeguards are written into cim-builder, a skill in the Investment Banking plugin of the anthropics/financial-services GitHub repository.